**A user picks a different model at turn 12**

In a chat product built on the Claude API with preserved thinking, a user may change models midway, landing on one that cannot read the thinking blocks written so far. The conversation loses that reasoning, yet nothing in the app's history handling is wrong. No test to date has seen a 400 from this situation, and the outcome is expected and unbilled. The response marks it with `model_binding_mismatch` entries.